Some leftovers in an old system prompt waste money, and others cost correct answers. On Claude Opus 5, a hand-rolled scratchpad, a retired thinking setting, and rules that contradicted one another were of the second kind: taking out any one restored between 7 and 11 accuracy points. The instructions "verify twice" and "be maximally thorough" were of the first kind, with removal saving a third of the cost per ticket and nearly that much, respectively. These findings come from the 44-ticket support-desk prompt audit that Anthropic ran in August 2026.